If the tooling that tracks an organization's networks already knows when addresses come and go, it can pass those changes to Claude directly. After an office move, it can add the new IP address that an active allowlist would otherwise reject. It can drop ranges that have fallen out of use, and it can pull the list so that someone can audit it. The feature for this is the IP allowlist part of the Claude Admin API, currently in beta.